For the documented MCP tunnel commands to find your Deployment, Secret, and Job in Claude Enterprise, the Helm release needs a name with `mcp-tunnel` in it. A name like `mcp-tunnel-3` meets that rule while still differing from an existing `mcp-tunnel` install. Leave the string out, and the resource names begin with `<release-name>-mcp-tunnel` instead, where those commands miss them.